Kofi, a QA engineer, followed the instructions when Claude lost its connection in his Slack thread: he mentioned it and expected the test run to resume. Moments later another lost-connection note appeared, and now he is tempted to send mention after mention until one works.

In Claude Tag, where people work with Claude by mentioning `@Claude` in Slack, a disconnect message begins "I got disconnected partway through and may not have finished" or "I lost my connection". It means the machine running the thread's session stopped partway through a turn. When the message comes back after a mention, the problem hasn't cleared yet. Kofi should wait a few minutes and then mention Claude in the same thread again. The conversation stays intact meanwhile, along with anything Claude pushed to a branch, opened as a pull request, or posted into the thread.